Suppose a developer signs in with `ant auth login`, runs `terraform plan` with the beta `anthropics/anthropic` provider, and the Claude API call uses a different credential with no warning. A forgotten export in the shell can explain it. Two environment variables beat every profile whenever the provider block leaves `profile` unset, including a federation profile selected by `ANTHROPIC_PROFILE`. They are `ANTHROPIC_API_KEY` and `ANTHROPIC_AUTH_TOKEN`.